**`env -u` in front of `docker compose`**

`env -u ANTHROPIC_BASE_URL -u ANTHROPIC_API_KEY -u ANTHROPIC_AUTH_TOKEN` keeps your shell's Anthropic values from reaching a self-hosted Claude Managed Agents server. Put it before each `docker compose` command:

```bash
env -u ANTHROPIC_BASE_URL -u ANTHROPIC_API_KEY -u ANTHROPIC_AUTH_TOKEN \
  docker compose up --build -d
```

The prefix is needed because Compose hands those variables to the server. Started from a shell that points at the self-hosted server, the server calls itself instead of the Claude API.